Ranking warm accounts, picking out expansion candidates and finding intent inside existing pipeline are tasks about companies that a Common Room workspace already contains. Those companies can be narrowed with signal, score, segment, CRM and custom-field filters, which the net-new type `ProspectorCompany` doesn't offer. For these tasks the Common Room plugin's prospect skill points Claude at the object type called `Organization`.